A real-estate CRM keeps token expiry times in its database as text like `2026-04-15T00:00:00Z`. The developer is copying those logins into a Claude Managed Agents vault (the beta store for MCP server credentials) and is unsure which type the expiry field wants. In the Anthropic Java SDK, `expiresAt` on an MCP OAuth credential takes a `java.time.OffsetDateTime`, so the stored text is parsed first.

The same type applies when creating a credential and when updating it:

```java
import java.time.OffsetDateTime;

// On BetaManagedAgentsMcpOAuthCreateParams.builder()
.expiresAt(OffsetDateTime.parse("2026-04-15T00:00:00Z"))

// On BetaManagedAgentsMcpOAuthUpdateParams.builder()
.expiresAt(OffsetDateTime.parse("2026-05-15T00:00:00Z"))
```

One conversion from the CRM's database column to `OffsetDateTime` therefore serves both the first import and every later rotation of the token.